**Does deleting the "External Storage" destroy my actual S3 bucket? I'm nervous about running that call.**

It doesn't. In Enterprise Frontier Safeguards (EFS, in beta), an External Storage is the record Anthropic holds of your customer-owned Amazon S3 bucket. It is a different thing from the bucket, and deleting it removes nothing from the bucket. You delete it through the Admin API, and with the Python SDK you pass the record's `estrg_` ID:

```python
client = anthropic.Anthropic()

deleted = client.beta.organization.external_storage.delete(
    "estrg_01SDCCSbTxrXDpWc1phhtcfK"
)

print(f"id: {deleted.id}")
```

The call returns an object whose `id` is the ID of the deleted External Storage. Some caution is still reasonable, because the delete can't be undone.